**Q: My server is slow to start and the MCP Inspector gives up connecting. Which timeout knobs exist per server?**

A catalog entry has three timing fields, all in milliseconds:

- `connectionTimeout` is the connect-time timeout and the one to raise here. It defaults to `30000`, and `0` disables it. Values above `2147483647`, the longest a timer can wait, are clamped to that number.
- `requestTimeout` is the per-request timeout.
- `taskTtl` is the time to live for tasks created with **Run as task**, and it defaults to `60000`.

This entry allows two minutes to connect:

```json
"my-stdio-server": {
  "command": "node",
  "args": ["build/index.js"],
  "connectionTimeout": 120000
}
```